Contextual retrieval widens what a retrieval system understands about each chunk of a document. With a Claude-written context snippet attached, the system has more than the chunk's contents: it also has information on how the chunk fits into the larger document structure and how it relates to other sections. Claude Academy's "Claude with Amazon Bedrock" course presents the technique as a way to improve the accuracy of RAG (retrieval-augmented generation) pipelines.